**Backend dev of ten years, first LLM project. What integration patterns does Anthropic describe for a Claude ticket routing script?**

Anthropic's ticket routing guide describes two. The underlying task is deciding how the Claude-based script fits into the architecture of your larger ticket routing system. Option one is push-based: the support ticket system sends a webhook event to your routing service, which classifies the intent and routes the ticket. Option two is pull-based: your code pulls the latest tickets on a given schedule and routes them at pull time. Both need the script wrapped in a service, and the APIs that your ticketing system provides determine which one you choose.